**Worked example: finding a product spec PDF through the Compliance API**

A product manager at a Claude Enterprise company used one PDF in three places: a claude.ai chat, a Cowork session on her laptop, and a Cowork session in the cloud. An administrator wants to know where its contents can be retrieved. One credential covers all three lookups: a Compliance Access Key with the `read:compliance_user_data` scope, which reaches the chat, message, and file endpoints as well as local and remote session transcripts.

**The chat.** Message bodies and file contents come from the chat, message, and file endpoints. Availability depends on the organization's retention rules for chat, file, and project content, which are indefinite by default, and on the user not having deleted the content sooner. The Activity Feed, the Compliance API's event record, keeps activity for 6 years independently of that policy, so its retention says nothing about whether the file survives.

**The laptop session.** The local session endpoints return it, given that she was signed in with her Claude Enterprise account. A PDF block is replaced by a placeholder `text` block (the image version reads `[image content not shown]`) with `truncated` set to `true`. The transcript shows what Claude was asked and what it returned, not what happened on the laptop.

**The cloud session.** The remote transcript omits non-text blocks entirely. In both session types, the file name can be found in tool-call inputs and outputs, and any artifact Claude generated appears inside tool-call inputs.

**A fourth case.** Had a script sent the PDF through the Claude API with an API key, or through a Claude Console workload, the Compliance API would expose no prompt text or responses, apart from a flagged message that the Safety Cases API returns.